**When removed server-managed settings stop hiding a policy helper in Claude Code**

Waiting for a relaunch was once necessary when server-managed settings had been removed but a cached copy still shadowed a policy helper at startup. Claude Code 2.1.257, from September 1, 2026, moved the run (or exit) to the moment the fetch reported the removal. For diagnosis, `/status` gained the helper's refresh failures in that version. The entry concerned is `policyHelper`, set through MDM or `managed-settings.json`.